**Comparison: a clinic with the formal review queue and a clinic without it**

The supervisor-review-queue skill belongs to the Claude for Law School Clinics plugin (`legal-clinic`) in Anthropic's claude-for-legal repository. What it does depends on one setting, the supervision style in `~/.claude/plugins/config/claude-for-legal/legal-clinic/CLAUDE.md`.

| | Formal review queue | Another style |
|---|---|---|
| Supervision style | "formal review queue" | flags or lighter-touch |
| State of the skill | Active | Dormant |
| Typical preference | A formal gate: student drafts, professor reviews, output releases | A gate seems too prescriptive; supervision runs through case rounds and one-on-ones |
| When the skill is run | It reads the flag triggers and proceeds | It has Claude explain that no formal queue exists and how to switch |

For a clinic in the right-hand column, the skill gives Claude this response, with the bracketed parts filled in:

> "The clinic is set up for [flags/lighter-touch] supervision — there's no formal queue. [Professor] reviews through [the clinic's existing structure]. To switch to a formal queue, edit CLAUDE.md → Supervision style."

Neither column is presented as the correct one. The skill describes the use of a formal review workflow as an open question for clinic adoption, with an answer that turns on how experienced the students are, how large the caseload is and how the professor already supervises.

The setting originates in the cold-start interview, the setup conversation in which the professor is asked which supervision model they want. The formal queue is one of three options offered there. The choice is not permanent, since the professor can change it later.